# Design note: plugin skills and your own skills for HR in Claude

In Claude, a skill is a stored set of instructions for one task, started by typing `/` and its name in a chat. An HR team can get skills ready-made or save its own.

## Ready-made: the Human Resources plugin

Adding this plugin brings in a set of skills at once, spanning recruiting, onboarding, performance reviews, compensation analysis, and policy guidance. They run in any chat afterward. Two examples are `/policy-lookup`, which locates company policies and explains them in plain language, and `/onboarding`, which produces a new hire's onboarding checklist and first-week plan. The plugin can be customized so its skills match the team's process.

## Home-made: a request that already worked

When a chat has produced a good first-week plan, the conversation can become a skill. In that same chat, send:

```text
Turn this request into a skill called first-week-plan. It should ask for the new hire's name, role, location, and start date, build the plan from our onboarding template, the hiring manager's notes, and the leave addendum for that location, mark anything still to confirm, cite the files it used, and list assumptions at the end. It should not send invitations or messages.
```

Save the skill once Claude finishes. Then test it one time: open a new chat in the project (the space holding the team's files and instructions), type `/first-week-plan` with identical details, and compare the two plans.

The manager's notes live in the project, so swap them before running the skill for a later hire. Where skills are turned off, reusing the first message is the fallback.